One line in a chat alert bot at a robotics manufacturer treats any empty value as "no roles". Occasionally it warns that the firmware team has lost its permissions in the company's Claude Enterprise (claude.ai) organization, and a check minutes later shows nothing changed.

The bot is merging two different answers from the Admin API. A group's `role_ids` field lists the custom roles attached to it. An empty array means the group has none. A `null` means role data was temporarily unavailable for that read.

```python
if role_ids is None:
    action = "retry"      # degraded read
elif role_ids == []:
    action = "alert"      # group has no roles
else:
    action = "ok"
```

On `null`, the bot should request the group again with `GET /v1/organizations/rbac_groups/{rbac_group_id}` and decide only once a list comes back.